`xhigh`, short for extra high, is the effort level to start with for coding and agentic use cases on Claude Opus 4.8, and it is the best setting for most of them. Effort is the parameter that weighs Claude's intelligence against token spend. The `high` level balances token usage and intelligence, and it serves as the recommended minimum for most intelligence-sensitive use cases.